# Questions and Answers: Why Attorney Direction Matters When Using Claude

These answers give Anthropic's perspective as of June 2026. They are not legal advice.

**Did a court rule that AI use destroys privilege?**
The holding in *United States v. Heppner* (S.D.N.Y. Feb. 2026) was narrower than that. A criminal defendant used a consumer AI account himself, without his lawyers, and the court found that this was not privileged work product. Two things drove the result: the consumer privacy terms and the absence of attorney direction. The opinion was silent on lawyers using enterprise tools. Its citations to *United States v. Adlman* and *United States v. Kovel* left open that enterprise-level AI directed by an attorney may be privileged.

**Does sharing material with a vendor such as Anthropic waive protection?**
Anthropic's view is that disclosure to a non-adversary vendor bound to confidentiality waives neither attorney-client privilege (confidential lawyer-client communications on legal advice) nor work product (material a lawyer prepares in anticipation of litigation). Court reporters, translators, e-discovery platforms and document-review vendors are used on the same basis.

**What strengthens the position?**
A lawyer should visibly direct the work, so that Claude's output is the attorney's draft and does not stand in for advice. The same practice keeps AI use clear of unauthorized-practice concerns, which are surfacing where people use these tools in place of a lawyer instead of under one.

**Do bar rules forbid generative AI?**
ABA Formal Op. 512 (2024) does not, nor do the state and local opinions issued since, which include New York City, D.C., Texas, Florida, Oregon, Pennsylvania and Alaska. They apply duties that lawyers already have: competence, confidentiality, supervision and verification. Email and cloud storage reached a similar standard of reasonable care in choosing and overseeing the vendor.